`plugin_name_taken` (409) calls for a check before any follow-up upload to the Claude Enterprise Plugins API. The plugin in `details.plugin_id` holds the name, and someone else might have made it. Get that plugin and read `created_by`, which is `null` when no creator is recorded. Upload versions to it only if it is the plugin you meant to update. In any other case, or when `plugin_id` is absent, upload under another name.

```json
"details": {
  "error_code": "plugin_name_taken",
  "plugin_id": "plugin_01Hq3vX8kZcN2mB7pR4tY9wL"
}
```